"Act now before it's too late" is a pressure tactic. "This is tax-free," written with no qualifier or scope, states a tax conclusion as certain, and legal conclusions stated that way are treated alike. "We only charge X" omits material fee components if other costs exist. All three are examples of language marked for rework by the SEC compliance checklist (July 2026 snapshot), the reference file in the compliance skill of Anthropic's Claude for Financial Advisors plugin.